A QA engineer wants Claude to click through her company's checkout pages. She began writing a separate tool definition for each action, inventing names and descriptions, and the list keeps growing.

The browser use tool on the Claude API removes that work. Like the computer use tool, it is a client toolset: a single entry in `tools` declares a fixed set of member tools. Anthropic defines each member's name, description and input schema, and her application runs every call.

```json
{ "type": "browser_toolset_20260801" }
```

The entry takes no `name` field, because the dated `type` already determines what the members are called. That date also keeps her handler code stable. New members arrive only with a new dated `type`, so the set she implements for `browser_toolset_20260801` will not grow until she switches to a different type string.